**Am I right that Satispay's CTO praised Claude Code's reviews as well as the code it wrote?**

That's correct. Speaking in Anthropic's case study about Satispay's mid-2025 evaluation of AI coding tools, Chief Technology Officer Fabio Rapposelli said: "Claude Code's output, both the code it wrote and the reviews it produced, was considered best across the board." On the reviews specifically, he said they "caught real issues, with real explanations, at a quality our engineers recognized as genuinely useful." He added that "Other tools weren't playing in the same league." These are Rapposelli's assessments, drawn from an evaluation run on real tickets in Satispay's Java and Spring services.